**Q: What kinds of requests set off the competitive-analysis skill?**

A: The `competitive-analysis` skill, part of the Market Researcher plugin in Anthropic's anthropics/financial-services repository, lists six request types it is meant for: a competitive landscape, a competitor analysis, a peer comparison, a market positioning assessment, a strategic review and an investment memo deck. Its description also names casual phrasings that trigger it, including "who are the competitors to X", "benchmark X against peers" and "build a market map". Beyond those, it applies to any request to evaluate competitive dynamics across an industry systematically. Once triggered, it guides Claude through building a competitive landscape deck.